**A store count that comes up short**

A script that counts a workspace's Claude Managed Agents memory stores (beta) with a plain list call reports fewer than exist whenever some have been archived, because the default listing leaves those out. One flag set to `true` completes the picture. Its name is `include_archived`, spelled `IncludeArchived` in C# and Go and `includeArchived` in Java and PHP. Every result offers `id`, `name` and `archived_at`, as this Python loop shows:

```python
for memory_store in client.beta.memory_stores.list(include_archived=True):
    print(memory_store.name, memory_store.id, memory_store.archived_at)
```